In a parcel-locker support bot, the sign-in code asks the company's identity provider for a token once, stores it in a variable, and retries the swap for Claude API access whenever a response goes missing. Some of those retries get rejected.

The swap is a Workload Identity Federation exchange, in which a JWT is traded for a short-lived Anthropic access token. JWTs that carry a `jti` claim are single-use by default. If an earlier attempt already exchanged the token, presenting it again fails with the reason `jti_reused`. Retry loops are the usual cause of this failure.

A workload that fetches its own identity tokens should mint a fresh JWT for each exchange rather than reuse a cached one. For the support bot, the call to the identity provider belongs inside the retry loop, so every attempt carries a new token.